**I thought the IP allowlist only filtered model calls. Why can't a coworker open the Claude Console from a café?**

Its reach goes beyond model calls. In a Claude Platform organization, IP allowlisting (a beta feature) restricts UI access to the Claude Console, so someone on a network outside the list is kept out of it.

Organization-level APIs are in scope as well. The Admin API and the Compliance API fall under the allowlist when the key being used covers only this organization. A Claude Enterprise organization, which has its own IP allowlist, applies it to those same two APIs on the same condition: the key covers only that organization. Any script that calls either API with such a key needs to run from a listed address.